**Finding out why a crash keeps happening**

Tomás leads a mobile team, and the same crash keeps coming back. He knows that it happens, but he wants an explanation of the underlying cause and a proposed way to fix it. Before he connects anything to Claude, he asks what the link to his error tracker could actually do.

The Sentry connector's listing in the Claude marketplace names five capabilities. It can access Sentry Issue and Error details, create projects, query for project information, trigger a Seer Issue Fix run to generate root cause analysis, and retrieve solutions.

The last two match what Tomás wants. By the listing's description, a Seer Issue Fix run produces the root cause analysis, and the connector can retrieve solutions as well. Access to Issue and Error details would supply the specifics of the crash itself.